`helm show values`, run with the chart address used to install the chart, prints all values of the Helm chart for the Claude Enterprise MCP tunnel stack. When you set any of those values in `values.yaml`, write each key only once. Helm handles a repeated key by keeping only its last block, and it gives no warning that the earlier block was dropped.